**Trying the Claude API at no initial cost**

Someone who wants to run a few test requests against Claude before paying can do so on a new account. Newly created Claude Platform accounts come with free credit for trying out the Claude API. The amount is small and is intended for testing. To keep making calls after it is gone, the account holder adds credit at platform.claude.com, the site known as the Claude Console.